**Q: A new proposed rule showed up in our tracker and nobody got pinged on Slack. What does the claude-for-legal regulatory plugin need before it sends that message?**

Two conditions must both hold. In the regulatory-legal plugin, the `comments` skill sends a Slack direct message on first detection of an NPRM (notice of proposed rulemaking) only if the Slack MCP is configured and `owner_slack` is set. If either is missing, that DM isn't sent, so check both.

The recipient is the comment decision owner. The NPRM entry itself is populated by a different skill, reg-feed-watcher, and this notification is tied to the first detection of that NPRM.